Imagine a warehouse table that holds today's cost by product, including one row with no product. Tomorrow's pull of the same day may place that cost under `claude_code`, for example, because a data refresh has since assigned the product and, where one exists, the user. Merging would keep the old row beside the new one and count the cost twice, so the re-fetched day should overwrite what was stored. In the Claude Enterprise Analytics API, such recent usage and cost appears as `product: null` and stays out of `user_usage_report` and `user_cost_report` while it has no user.